**How to prepare a Claude Cowork deployment in a law firm or legal department**

These steps draw on the answers that Anthropic gives CIOs and IT leaders in its Claude for legal adoption roadmap. Claude Cowork is Anthropic's desktop application.

1. **Review what lands on the endpoint.** Cowork ships as a signed desktop application for macOS and Windows. It runs in user space like a standard application, needs no kernel-level components, and receives updates through standard auto-update channels.

2. **Distribute it with existing tools.** IT can deploy and manage Cowork through mobile device management (MDM) and standard endpoint management tools.

3. **Set up identity.** Enterprise plans include single sign-on (SSO) via SAML, SCIM for user provisioning, and role-based access controls. They also include admin-managed plugin marketplaces. These controls cover Claude.ai as well as Cowork.

4. **Explain file access to users.** Cowork reads only the files in folders that a user has explicitly granted from inside the application. The access is scoped per user, in the same way that modern desktop applications on macOS and Windows handle file permissions. Cowork does not index the user's drive in the background.

5. **Provision workflows centrally.** Plugins, skills, and connectors can be provisioned through the admin-managed marketplaces in both Claude.ai and Cowork instead of being installed user by user. IT then has a single place to control two things: which workflows are available, and which approval steps are required before output moves downstream. This is the roadmap's answer for setting firm-wide policies and guardrails.